**Replacement key for `api_key_not_restricted_to_organization`: parent or linked organization?**

Create it in the linked Claude Console organization, the one where the rejected key was made. The Claude Compliance API returns this 400 for a linked Console organization with Enterprise Frontier Safeguards when the key predates the moment the Compliance API turned on for that organization alone. Such an older key can cover every organization under the parent.

The steps are short:

1. Create a new Console Admin API key in the affected linked organization.
2. Put the new key into your integration in place of the old one.
3. Resend the request.

The new key is restricted to that organization, which is the condition the error message asks for.